**Platforms and authentication in the Endor Labs Agent Kit**

The Endor Labs Agent Kit, a Claude Code plugin that sets up endorctl (the Endor Labs CLI), supports three operating systems: macOS, Linux, and Windows. On macOS, both Intel and ARM are supported. For authentication the plugin offers two methods, one being browser-based OAuth and the other being API key credentials.